**`EnvironmentWorker`, the session tool runner and `bash`: time limits**

`EnvironmentWorker` and the session tool runner are helpers that serve custom tools for Claude Managed Agents. A custom tool served by either one gets 325 seconds, and creating the session with async tools doesn't lift that limit. Other calls keep their limits too: `bash`, for example, has about 5 minutes. The exception is a custom tool that your own code answers directly, using neither helper. That kind of call has no time limit and is the one to use for longer work.